**Retrieving a file that appeared in a chat**

When chat messages reference a file and the actual bytes of that file are needed, the Claude Compliance API provides a GET route for it. The caller places the file's ID in the URL and ends the path with `/content`, and the API sends back the file's binary data. That route is `GET /v1/compliance/apps/chats/files/{claude_file_id}/content`, and its name is "Download file content". For images, the download is not always the original: older images, or ones whose original is unavailable, usually come back as JPEG copies.